Rerunning evals is the fifth and final review item when moving from Claude Fable 5.1 to Claude Fable 5.2 (`claude-fable-5-2`). The rerun should contain an effort sweep, meaning the same evals are tried at different levels of the effort parameter, which controls how deeply the model thinks. Begin that sweep at `high`. That level is the default for Claude Fable 5.2, so the first set of results reflects what the application gets before any effort tuning.